# How to block a directory connector with curl

These steps call the Set Connector Request Block endpoint of the Claude API, which stops an organization's members from asking for one connector in the connector directory. The endpoint belongs to the beta Connectors API. That API serves Claude Enterprise organizations only, and it excludes Claude Platform (Claude Console) organizations and organizations with HIPAA readiness enabled.

1. Get an Admin API key that has the `write:connector_requests` scope, which is the credential that the endpoint accepts. Store it in `ANTHROPIC_API_KEY`.
2. Find the ID of the connector's listing in the connector directory. It starts with `mcpd_` and matches `directory_connector.id` on Connector Requests and Connector Request Blocks. Store it in `DIRECTORY_CONNECTOR_ID`.
3. Send a POST with an empty body. Keep the `anthropic-beta` header, because a request that lacks it returns `404`, exactly as if the endpoint did not exist.

```bash
curl https://api.anthropic.com/v1/organizations/connector_request_blocks/$DIRECTORY_CONNECTOR_ID \
    -X POST \
    -H 'Content-Length: 0' \
    -H 'anthropic-version: 2026-10-21' \
    -H 'anthropic-beta: ce-connectors-2026-09-16' \
    -H "Authorization: Bearer $ANTHROPIC_API_KEY"
```

4. Read the response. A `200` returns a `BetaConnectorRequestBlock` object, shown here with placeholder values:

```json
{
  "created_at": "2019-12-27T18:11:19.117Z",
  "directory_connector": {
    "id": "id",
    "description": "description",
    "directory_url": "directory_url",
    "name": "name",
    "type": "directory_connector",
    "url": "url"
  },
  "type": "connector_request_block"
}
```

The outer `type` is `"connector_request_block"`, and `created_at` holds a timestamp. The nested `directory_connector` object describes the blocked listing through `id`, `description`, `directory_url`, `name`, `url` and its own `type`, which is `"directory_connector"`.